**Q: I've worked with support automation for years. How did Intercom's AI lead describe what Claude added, as opposed to plain automation?**

Fergal Reid, VP of AI at Intercom, framed it as a matter of quality. In the Claude customer case study on Intercom, he said: "With Claude, we're not just automating customer service—we're elevating it to truly human quality." Intercom uses Claude to power Fin, its AI agent for customer support. Reid also described the company's approach to development in the same case study, saying, "We build product at the very boundary of what's possible." Both statements are Reid's own characterization of Intercom's work.